**My understanding is that we need a CVP tier first, and then a separate sign-off for every product we offer. Is that how constrained product applications work?**

That's correct on both points. Anthropic's Cyber Verification Program (CVP) lets an organization apply for a constrained product once the organization is approved for a CVP tier, and the application is submitted in the Verification Portal. Approval is then granted per offering: each service or product needs its own. An organization with two products, for example, needs two approvals. A constrained product here means one built on Claude for defensive security work, where customers can't direct the model or see its raw output.